To create a Zoom meeting for a customer account, the example client in the partner-built Zoom plugin's Marketplace Publishing & ISV Guide posts the meeting data to `/users/{userId}/meetings`. Its usage sample supplies `me` as the user ID and a topic of "Team Sync":

```javascript
const client = new ZoomAPIClient('customer_account_id');
const meeting = await client.createMeeting('me', { topic: 'Team Sync' });
```

Listing users takes a `GET` request to `/users`. These two operations are exposed as the `createMeeting` and `getUsers` methods of the `ZoomAPIClient` class, which is constructed with the customer's account ID.